A QA engineer returns from vacation, opens Claude Desktop's Code tab, and picks the saved entry for her test-suite folder on her laptop. Desktop shows:

```text
Couldn’t switch environments: the Local environment isn’t available anymore.
```

Her new sessions also start on the team's build server without her choosing it.

Both symptoms mean an administrator has turned off local sessions, which run on your own machine. On such a device, new sessions default to the first SSH connection if one is configured, which explains the build server. Saved local environments show the error above when selected. If she tries to continue an existing local session, Desktop shows a message that local sessions aren't available on this device.

The fix is to choose an SSH or cloud environment in the environment selector, or to contact her IT team.